Bulk Photo & Video Upload for Etsy, a plugin in the Claude marketplace, describes its workflow in its listing as three steps. First, Claude matches each photo or video file to the right Etsy listing. Second, the seller checks that match. Third, the files are added to the listings. The seller's review therefore comes between the matching and the upload.